**Q: Where do I get pricing for Claude for Financial Services?**

There are two routes: contact Anthropic's Sales team, or visit the AWS Marketplace. Either one is the place to look for pricing and for implementation details on Claude for Financial Services, the solution that includes Claude Enterprise with specialized capabilities for financial analysis. If you have other questions about the product, direct them to the Sales team. When planning, keep in mind that the financial data provider connectors also require valid licenses for the providers you want to connect.